A girl has been promoted with her age group, yet her math skills sit well below what her class is studying, and each lesson leaves her further behind. Rori, the Claude-supported tutor from Rising Academies, tailors learning to a student's actual ability rather than nominal grade level. Owen Henkel, Product Manager at Rising Academies, explained the reasoning: "There's robust evidence that teaching students at their current level, with practice opportunities and immediate feedback, is highly effective. It's one of the few approaches that consistently works." Anthropic's case study on Rising Academies says this approach builds confidence as students progress at their own pace.